**Do I have to install an app to use my university's Claude account?**

No installation is required. Claude for Education works in any web browser: go to claude.ai and sign in with your university email address. The site works in both desktop and mobile browsers, so you can use it from a laptop or from your phone's browser without downloading anything. Claude also offers a desktop application and mobile apps if you prefer them, but the browser is enough to reach your university-sponsored account.